**Combined emoji and pasted cells in tag values**

A family emoji built from several joined symbols can't go into a Claude project tag value, because the joiners inside it are invisible characters; zero-width spaces are excluded for the same reason. A cell pasted with a tab or line break fails too, as does anything with another control character, leading or trailing whitespace, or a start like `ANTHROPIC:` in any case. `Research, Team B` is fine, since inner spaces and commas are allowed within 1–256 characters. These are the character rules of the beta project tags feature in the Claude Admin API.